The developer of a language-tutoring service copies her agent's notes about each learner into a backup table every hour, in case a bad edit overwrites something useful. Two edits within one hour still lose the middle state.

If those notes sit in a Claude Managed Agents memory store (public beta), the platform already keeps that history. A store is a collection of text files called memories that persists across sessions, and every mutation to a memory creates a memory version: an immutable snapshot with an ID beginning `memver_...`. Because a snapshot is taken per change, no intermediate state falls between backups. Versions accumulate for the lifetime of the parent memory, and they supply an audit trail and point-in-time rollback.

To inspect them in the Python SDK:

```python
for v in client.beta.memory_stores.memory_versions.list(store.id, memory_id=mem.id):
    print(f"{v.id}: {v.operation}")
```